A courier company's shared HTTP helper feeds every timing header into the same date parser, and it throws an exception the first time Claude throttles the dispatch team's export script.

Two headers on a Claude Compliance API 429 use different formats. `retry-after` is a count of seconds, while `anthropic-ratelimit-requests-reset` is an RFC 3339 timestamp for when the window resets:

```http
HTTP/1.1 429 Too Many Requests
date: Tue, 21 Apr 2026 14:38:02 GMT
retry-after: 25
anthropic-ratelimit-requests-reset: 2026-04-21T14:38:25Z
```

The reset here falls 23 seconds after the response date, yet the requested wait is 25. The gap is expected: `retry-after` might include a small safety margin beyond the reset time. That makes it the value to honor. The helper should read `retry-after` as a number, sleep that many seconds, and then send the next request.